Startup code in a city library's book-recommendation services wipes Claude-related environment variables before creating any client. The workaround exists because secrets exported on shared servers sometimes displaced the login chosen in code.

That happened with older SDKs. In the Go SDK v1, `ANTHROPIC_API_KEY` and `ANTHROPIC_AUTH_TOKEN` won over `option.WithConfig`, `option.WithProfile` and `option.WithFederationTokenProvider`. In the Java SDK v2, a key or token found by `fromEnv()` could be sent as well as the one set in code, or instead of it.

The SDKs for Claude API version `2026-10-21` (C# v13, Go v2, Java v3) use a credential passed in code as the only one. They read none from environment variables or from a profile on disk. In Java, this holds whether `fromEnv()` is called before or after the credential is set. Passing exactly one credential replaces the wiping code:

```go
client := anthropic.NewClient(option.WithProfile("work"))
```